The Claude API Java quickstart has two prerequisites: a JDK at version 25 or later, and a build tool on the `PATH`, which can be either Gradle or Maven. Its program, which uses the Anthropic Java SDK, is stored as `QuickStart.java` in the directory that holds the project's Java sources, usually `src/main/java/`. One command creates the project folder with that directory inside it:

```bash
mkdir -p claude-quickstart/src/main/java && cd claude-quickstart
```